The `<use_parallel_tool_calls>` prompt, the stronger system prompt for getting Claude 4 and later models to call multiple tools in one response, states its goal at both ends. It begins:

```text
For maximum efficiency, whenever you perform multiple independent operations, invoke all relevant tools simultaneously rather than sequentially. Prioritize calling tools in parallel whenever possible.
```

Its last sentence is:

```text
Err on the side of maximizing parallel tool calls rather than running too many tools sequentially.
```

It is recommended if the default isn't sufficient.